Before a team meeting, a regional sales director at a medical device distributor asks Claude for a leaderboard of her reps, best to worst, by how many tasks each finished in Common Room.

The manager-report skill from the Common Room plugin in Anthropic's knowledge-work-plugins repository doesn't produce that list. It tells Claude: "Don't score, rank or compare named reps."

Two things remain allowed. Team totals are fine, such as the number of tasks the whole group marked done. Per-rep raw counts are also fine, provided the reps are listed in alphabetical order and not sorted by a metric. The director can therefore get a table in which Alvarez, Brennan and Chu appear in that order with their `tasksMarkedDone` counts beside their names, with no rank, no score and no comparison of one named rep with another.